**Has any of Sett's customers spoken publicly about what it's like to use them?**

Daniel Fridman, Performance Lead at Papaya, is quoted in Anthropic's case study on Sett, which identifies Papaya as a Sett customer. He said: "Creative is the fuel for growth, and Sett makes sure you never run out." He went on: "It helped us test bold ideas, adapt to new trends, and stay ahead of the game. What used to take weeks or even months now takes days." Sett is the Tel Aviv company that uses Claude to build playable ads, the interactive mini-games that mobile game studios use to acquire users.